**Design note: rolling out an API-key custom connector on a Claude Team or Enterprise plan**

*Context.* An owner is adding a custom connector that links Claude to a task-management service through a remote MCP (Model Context Protocol) server. The server authenticates with an API key, and some of its tools open a live task board in the chat.

*Credential type.* A connector may use an API key or other fixed credential instead of OAuth sign-in, or in addition to it. The value is stored encrypted, like other connector credentials.

*Decision 1: issue a narrow key.* On Team and Enterprise plans, everyone who uses this connector reaches the service with the same credential. A key with broad administrative reach would be the key in use for every member. The owner therefore supplies a credential limited to what members should access.

*Decision 2: review the interactive tools.* A connector that displays a live app, such as a task board, dashboard, or design tool, directly in the conversation is an interactive connector. Members can check off tasks, filter data, or adjust settings in it without leaving the chat. Those actions use the same permissions granted when the tool was connected, which is a further reason to keep the access narrow.

*Decision 3: switch off unwanted interfaces.* Team and Enterprise plan owners can disable specific tool calls that render interactive connectors. The control is in Organization settings > Connectors, and the owner uses it for any board the team does not need.